Six weeks into his first semester, Malik has four syllabi and two half-built outlines. He wonders whether six documents are enough to set up a study assistant.

He can go ahead, but his profile will carry a warning. The cold-start-interview skill of the law-student plugin, in Anthropic's claude-for-legal repository, ends its questions with a materials intake that targets 10 to 20 items. Outlines, graded essays, old exams, MBE sets, syllabi and papers all count as materials. If fewer than 10 materials were shared, the skill adds a `LIMITED DATA` flag to the practice profile, the file that records the student's setup. The plugin's README says that downstream skills will be thinner until more is added. With six items Malik gets the flag; sharing four more during the intake, such as old exams from the same professors, would bring him to 10.